When does a support ticket actually get routed by a service that uses Claude? There are two answers. Routing can follow the arrival of a webhook event from the ticket system, with the service classifying the intent and routing the ticket once triggered. Routing can also happen when your code makes its scheduled fetch of the newest tickets. Event-triggered timing belongs to push-based integration, and timing tied to the scheduled fetch belongs to pull-based integration.